`anthropic-ai/sdk` is the Composer package for the official Anthropic SDK for PHP, the library through which PHP code calls the Claude API. It is installed together with `guzzlehttp/guzzle` in a single command:

```bash
composer require "anthropic-ai/sdk" "guzzlehttp/guzzle"
```

Once both packages are in the project, `Anthropic\Client` can be imported and instantiated with `new Client()` to send requests to models such as Claude Opus 5.6 (`claude-opus-5-6`).